**Q: A user signed in to Claude Desktop on our Claude for Government deployment, but the model picker is blank. I assume our device profile is broken, so should I redeploy it?**

Redeploying won't help, because an empty model picker does not mean anything is wrong with the device's configuration. The place to look is the user's account. Ask an organization owner, the role that manages the user's organization in Claude for Government, to check which seat tier the user has and which models that tier includes. In the admin view of the web portal, the Users page under People lists each member's role and seat tier. Once the owner has checked, restart Claude Desktop.